Marcus runs sales training, and his team's bot is supposed to capture practice calls. It enters the meeting, yet capture never begins. He asks his engineer what options they have.

In the Zoom Meeting SDK on Linux, being unable to start raw recording means the app has no recording permission. That is the cause given by the Meeting SDK Linux reference in the partner-built Zoom plugin (anthropics/knowledge-work-plugins), which offers three alternative fixes:

1. Wait for the host to grant recording permission.
2. Put a `recording_token` in the config, obtained from Zoom's Recording Token API.
3. Join as host using `onBehalfOf_Token`.

Both token settings appear, empty, in the reference's sample `config.txt`:

```
recording_token: ""
onBehalfOf_Token: ""
```

The first fix depends on the host acting. For either of the other two, Marcus's engineer fills in the matching line of the config.